`"permission_policy": {"type": "auto"}` tells Claude Managed Agents to decide on tool calls one at a time instead of by a fixed rule. For each call, the server considers three things: the tool, the input of that call, and the session content so far. It then produces one of three outcomes: the call runs, the call is denied, or the call pauses for your client's approval.

```json
{
  "type": "agent_toolset_20260401",
  "default_config": { "enabled": true, "permission_policy": { "type": "auto" } }
}
```